**Habit tells me to write `ant files upload --file @report.pdf`. Right?**

Drop the `@`. In the `ant` CLI, a flag that takes a file path accepts the bare path:

```bash
ant files upload --file ./report.pdf
```

The `@` prefix has a different job. An `@file` reference pulls a file's contents into a string or binary field of the Claude API request. You use it inside a stdin document (a JSON or YAML body on standard input) or inside a structured flag value such as the one for `--message`. Prefix the path with `@` and wrap it in quotes, as in `data: "@./scan.pdf"` for a PDF or `system: "@./prompts/researcher.txt"` for a prompt.